Three web-configuration symptoms in a Zoom App trace to three separate settings, according to the Zoom plugin for Claude. If cookies don't persist, they need `sameSite: 'none', secure: true`. If the frontend hits cross-origin (CORS) errors, the backend URL is mismatched, and the developer either makes requests same-origin or configures CORS. If the app opens normally in a browser yet fails to load in Zoom, it lacks the directive `frame-ancestors 'self' zoom.us *.zoom.us`, which belongs in the app's Content Security Policy (CSP) headers.